**Comparing the Create, Update and Delete calls for Claude API Workspace Members**

Create, Update and Delete Workspace Member are three operations in the Claude API that act on the members of a Workspace. Each is identified by a combination of HTTP method and path. In the paths below, `{workspace_id}` stands for the ID of the Workspace and `{user_id}` for the ID of the User.

| Operation | Method | Path |
|---|---|---|
| Create Workspace Member | POST | `/v1/organizations/workspaces/{workspace_id}/members` |
| Update Workspace Member | POST | `/v1/organizations/workspaces/{workspace_id}/members/{user_id}` |
| Delete Workspace Member | DELETE | `/v1/organizations/workspaces/{workspace_id}/members/{user_id}` |

**Create and Update.** Both of these use POST, so the method alone does not separate them. The difference lies in where the path ends. Create Workspace Member posts to the path that stops at `members`, which is also the path that List Workspace Members reads with GET. Update Workspace Member posts to the longer path, which carries a User ID as its final segment.

**Update and Delete.** Here the relationship is reversed. The two operations address an identical path, ending in `/members/{user_id}`, and the method decides which one is called. Sending POST to that path calls Update Workspace Member, and sending DELETE to it calls Delete Workspace Member.

**Create and Delete.** These two have neither method nor full path in common. Create is a POST whose path holds one placeholder, `{workspace_id}`. Delete uses the DELETE method, and its path holds two placeholders, `{workspace_id}` and `{user_id}`.